Before a colleague adds an advertising tool to Claude, an operations manager at a furniture retailer wants to know one thing: has anyone confirmed that the developer is who it says it is?

The tool in question is Google Ads by Markifact, a plugin made by Markifact for creating, managing and reporting on Google Ads in Claude. Its page in the Claude marketplace has a field labeled "Developer tier", and the value shown there is Verified.

The marketplace defines the term this way: "Verified plugins come from developers whose identity Anthropic has verified." The tier is therefore a statement about the developer's identity, and the party that did the verifying is Anthropic. The manager can note that Google Ads by Markifact carries the Verified tier and that Markifact is the developer it applies to.